Claude Tag read-only mode must be switched off by an organization owner before anyone can make a change that the mode refuses and that the Claude Tag API (beta, Claude Enterprise organizations only) has no endpoint for. Disconnecting a Slack workspace is one such change. While the mode is off it refuses no manual changes of any kind in claude.ai or Slack, and that remains true until an owner turns it back on.